# Review notes: a token handler for Claude Tag grants

The change under review adds support for Claude Tag's identity tokens to a team's OAuth 2.0 authorization server. Claude sends such a token for an agent (its identity in one Slack channel) and expects an access token back. The author summarized the handler's rules this way:

```text
1. Verify issuer, JWKS signature, audience and expiry with a JWT library
2. Require typ = JWT
3. Issue a token once verification passes
4. Reject tokens that carry unknown claims
5. On refusal: 400 {"error": "invalid_grant", "error_description": "<reason>"}, not logged
```

**Rule 1** is right. A standard JWT or OIDC library configured with those four values is required.

**Rule 2** is too narrow. The server must accept `oauth-wag+jwt` as well as `JWT` in the `typ` header, and some libraries refuse the former unless they are told to allow it.

**Rule 3** blocks the merge. Tokens for every organization come from the same issuer, so passing verification doesn't show that a token is yours. At minimum, reject any token whose `sub` lacks your **Subject prefix** (`wimse://identity.anthropic.com/org/<your organization ID>/agent/`), or pin `iss` and reject any `tenant` other than your organization ID. The console's connection check, a probe that runs for gateways, doesn't run for token endpoints, so no test will catch this gap. The handler also has to decide what the agent may do, for example from the agent ID that ends `sub`.

**Rule 4** should be reversed. Tokens may carry additional opaque claims, and unrecognized ones are to be ignored. Rejecting a repeated `jti` is allowed, since each grant brings a fresh token with a new one.

**Rule 5** refuses correctly, as any non-`2xx` status would. Claude reads only the `error` code and shows `error_description` to nobody, so write the reason to the server's log.